**Memory folders need no manual path setup**

A travel-planning app uses Claude Managed Agents (beta) in a self-hosted sandbox environment. Each session has two memory stores attached: traveler preferences that the agent updates, and a destination handbook attached with `access: "read_only"`. Local copies sit under `/mnt/memory/<store>/`. The Python developer, whose working directory is `/workspace`, is preparing code to grant the file tools access to both folders.

With `EnvironmentWorker`, the SDK helper that handles polling, setup and tool runs end to end, that code is unnecessary. The worker manages `AgentToolContext`, the execution context for tool calls, and itself adds the session's memory store directories to `allowed_roots` (TypeScript: `allowedRoots`; Go: `AllowedRoots`), the extra directories that file tools can reach.

It also adds directories of stores attached with `access: "read_only"` to `read_only_roots` (TypeScript: `readOnlyRoots`; Go: `ReadOnlyRoots`). So `write` and `edit` refuse paths in the handbook.